**How do I put Claude's reply back into my messages slice in Go?**

*I'm writing my own tool loop with the Anthropic Go SDK. `client.Messages.New` gives me a response, but my history is `[]anthropic.MessageParam` and the types don't match. Do I have to copy every block by hand?*

No. The response is a `Message`, and its `ToParam()` method converts it into a `MessageParam` in one call. Append the converted assistant turn to your history before you process any tool calls, so that the tool results you send next follow the turn that requested them.

```go
resp, err := client.Messages.New(context.Background(), anthropic.MessageNewParams{
    Model:     "claude-opus-5-6",
    MaxTokens: 16000,
    Messages:  messages,
    Tools:     tools,
})
if err != nil {
    log.Fatal(err)
}
messages = append(messages, resp.ToParam())
```